"We're on Google Cloud, so we're covered," says a note in the planning doc for a crop-advisory app sold to farm cooperatives. The app uses Claude Sonnet 5.6, and a cooperative wants to choose who holds its safety data. The note skips a detail that decides the outcome.

Google Cloud has two Claude offerings, and Enterprise Frontier Safeguards (EFS), which keeps safety data in a bucket the vendor or an eligible customer holds, covers them differently. Both support EFS for customer traffic in beta on the Messages API. Claude Models on Google Cloud (Anthropic managed) lists Fable, Opus, Sonnet and Haiku models, including Claude Sonnet 5.6. Claude Models on Google Cloud (Google managed) lists only Claude Fable 5.2, 5.1 and 5.

To keep Claude Sonnet 5.6 with EFS, the team uses the Anthropic managed offering. Staying on the Google managed one means switching to a listed Fable model.